**Q: Is there a systematic way to desk-check a Claude Managed Agents config? The job: "Read our sales file, check prices on the supplier's site, post a summary to Slack."**

Walk the description clause by clause and apply five tests:

- **Verbs:** each maps to an enabled tool or MCP server. "Check prices" needs `web_fetch` or `web_search` at `enabled: true`, and "post to Slack" needs the Slack MCP server.
- **Credentials:** every MCP server and repo mount has one, here a vault credential for Slack.
- **Hosts:** each external host is reachable under the networking setting. With `limited`, the supplier's site goes in `allowed_hosts`, and the Slack server must be allowed.
- **Resources:** every referenced file, repo or dataset is mounted, including the sales file.
- **Completion:** "done" is checkable.

Resolve any gap before running.